**Decision guide: which part of an agent to change, following Vercel's view**

Andrew Qu, Chief of Software at Vercel, broke an agent into four parts while describing eve, Vercel's framework for building agents, in an interview with Anthropic. The parts are tools, the initial system instructions, skills, and channels. Skills are packaged knowledge or processes for an agent, published by Anthropic as an open spec. The questions below apply Qu's remarks.

**Is the change about how people communicate with the agent?** That concerns channels, which Qu defined as the interfaces for communicating with the agent.

**Is the goal to iterate on what the agent knows or does?** Look at skills first. Qu said they are probably the biggest thing people customize. The system prompt will be dense, he said, but Vercel thinks people actually iterate by adding skills and removing them.

**Is the process outside software development?** It can still be a skill. Qu had seen legal, marketing and sales skills, and said he had seen people make a skill for anything that is a process someone wants to embed into an agent. He called these some of the best, most novel use cases. His reason for singling them out was that coding agents are getting so good at coding that they need to improve at other things too.

**Is the person who knows the process not a programmer?** That person can be the author. According to Qu, skills have opened the door for non-technical people with a background in a specific field to contribute to the AI ecosystem.